Thinking titles fill the silent part of a streamed Claude Messages API response. They are short status lines, in beta behind `thinking-display-titles-2026-12-01`, that say what Claude is working on while it thinks. The feature fits an app whose responses stream and whose users would otherwise wait with no text during long reasoning. It also assumes that the app wants a status line, not the reasoning itself. Setting `thinking.display` to `"titles"` on the streamed request turns them on.